**`clear_thinking_20251015`**

`clear_thinking_20251015` is a context editing strategy in the Claude API, meaning a rule for automatically removing old content from a conversation's context. It clears the thinking blocks that accumulate and consume tokens when extended thinking is used. According to the Claude Cookbook memory tutorial (for Claude Sonnet 4.6, dated May 22, 2025, with context management in beta), the strategy requires thinking to be enabled in the same API call. The relevant Python arguments are:

```python
betas=["context-management-2025-06-27"],
thinking={"type": "enabled", "budget_tokens": 1024},
context_management={"edits": [
    {"type": "clear_thinking_20251015",
     "keep": {"type": "thinking_turns", "value": 1}}
]},
```